Two tool restrictions make up the structural guardrails in Anthropic's plugin for financial advisors. File-parsing subagents get an allowlist containing only read-only tools. Connector-reading subagents, which pull data from connected third-party systems, cannot use shell, file-write or web tools. The README of Claude for Financial Advisors sets these apart from its other safeguards, noting that the skills and agents are written as instructions rather than code and that only some guardrails are structural.